An energy auditor has two charts to fit into a client report and is unsure what shape each should take. One follows a building's electricity use across two years, and the other compares usage among five buildings. The data-visualization skill in Anthropic's Data Analyst plugin treats aspect ratio, the proportion of a chart's width to its height, as one of its layout principles, and the appropriate ratio depends on what the chart shows. Time-series charts should be wider than tall, in the range of 3:1 to 2:1. Comparison charts can be squarer. The auditor would make the two-year chart two to three times as wide as it is high, and could give the five-building comparison a shape closer to a square.